Privacy Legal is the Claude plugin for privacy practice in Anthropic's Claude for the legal industry guide. It reviews DPAs (data processing agreements) against the user's playbook and triages PIAs (privacy impact assessments) and DPIAs (data protection impact assessments). It drafts responses to DSARs (data subject access requests) with the right statutory timeline. Privacy Legal also watches for drift between what an organization's policy promises and what its practice does.